An "Undo" button is next on the roadmap for a bike-shop inventory tool, so mechanics can bring back an earlier draft of the agent's parts notes. The developer scans the SDK for a method that restores old text and finds none.

Claude Managed Agents memory stores (beta) have no dedicated restore endpoint. To roll back, retrieve the memory version (the immutable snapshot of a change) that you want, then write its `content` back with update, `POST /v1/memory_stores/{memory_store_id}/memories/{memory_id}`. In Python:

```python
version = client.beta.memory_stores.memory_versions.retrieve(
    version_id,
    memory_store_id=store.id,
)
client.beta.memory_stores.memories.update(
    mem.id,
    memory_store_id=store.id,
    content=version.content,
)
```

If the parent memory has been deleted, use create instead, `POST /v1/memory_stores/{memory_store_id}/memories`, with a `path` and that content. This works provided the version is still retained, and past versions might be deleted after 30 days.